**One gRPC message per event in the openshell-policy collector**

`agentpolicy collect-audit`, the collector in the openshell-policy reference (anthropics/claude-quickstarts), receives each NVIDIA OpenShell event as its own gRPC message. If an agent plants a newline in a path, the newline stays inside that one event, which then fails the strict parse, and no forged second event begins. Reading the sandbox supervisor's stderr line by line would lack this property. One option remains open to the agent: it can use a rule it legitimately holds more often, which keeps the rule alive through `shrink`, the step that removes unused grants. The design regards that as use.